A clothing retailer's merchandiser wants the fabric added to the titles of a large range of shirts, and she does not want a bad format repeated across all of them. The catalog-listings skill, part of the merchant agent in Anthropic's anthropics/commerce-agents repository, sets an order for bulk fixes. Claude is to show the pattern on one or two listings first and stage the rest, meaning hold them for approval, only after the operator confirms it.

The remaining edits go in batches within the per-change item cap, the limit on items in a single change, and Claude says how many batches there are. Scope is limited too: a bulk change contains the edits the operator asked for. If Claude notices thin descriptions on some shirts along the way, it offers that fix as a separate proposal.